Skills that create documents in Claude produce a downloadable file, which can be saved to the computer or directly to Google Drive. There is one exception. If Claude Slides and Claude Docs are turned on for the user, asking for a deck or a document can create an artifact instead. The user keeps working on that artifact with Claude and exports it when finished.